Retention for a Claude conversation with open tool calls depends on whether it sits on a message thread. On a thread, which isn't eligible for zero data retention (ZDR), the thread's retention covers everything, and running calls are no exception. Off a thread, the open calls bring no storage of their own. The Messages API feature behind such calls is async tools, which works on select models and is itself ZDR eligible, subject to restrictions for Covered Models.